**Forum thread: replacing three per-language ticket models with Claude**

**Question.** We run separate ML classifiers for English, German and Japanese support tickets, plus some old keyword rules. A product launch adds two categories next month. Nobody can say why the models send long, rambling tickets to "General." Would Claude help?

**Accepted answer.** Several things you describe are known indicators for choosing Claude over traditional ML.

Start with languages. Traditional approaches typically need a separate model or an extensive translation process for every supported language, which is how you ended up with three. Claude classifies tickets in various languages without those extras.

Your launch is another indicator. Changing an established ML approach is laborious and data-intensive, while Claude takes on new classes or altered definitions without extensive relabeling of training data.

The "General" pile is typical too. Traditional models often struggle with unstructured text, need extensive feature engineering, and frequently misclassify outliers or drop them into a catch-all category. Claude works from content, context and nuance instead of strict ontological structures, which can potentially leave fewer tickets for manual handling.

As for not knowing why: many traditional models reveal little about their decisions. Claude can give a short explanation with each classification, which helps your team trust the routing and adjust it when needed.

**Follow-up from the answerer.** Before you build, audit those keyword rules. List every automated rule or workflow in place, note the cases in which each one fails, and ask agents how they treat edge cases and ambiguous tickets. Knowing how people handle those cases makes it easier to work with Claude on them.